**Q: My understanding is that the International Rescue Committee's Claude pilot left the data pipeline alone and changed only how the data was displayed. Is that accurate?**

Yes. Rather than overhaul its data pipeline, the International Rescue Committee (IRC) changed a single variable: visualization. In 2025 it piloted a new approach to health data visualization by deploying Claude Enterprise to frontline health staff and measurement specialists. Burkina Faso served as one of the pilots, and it was supported by an in-kind license from Anthropic. The facilities run by ministries of health did not have to change how they collect data.